**`temperature`, `top_p` and `top_k` on Claude Sonnet 5.5**

`temperature`, `top_p` and `top_k` are request parameters that must stay at their defaults on Claude Sonnet 5.5. The Claude API rejects a request to `claude-sonnet-5-5` that sets any of the three to a non-default value. The restriction is not tied to extended thinking, Claude's step-by-step reasoning before an answer: it applies with thinking and without it.